**We got approved for the Cyber Verification Program on Claude Enterprise, but nothing has changed. Where do I switch it on?**

Approval alone doesn't activate the Cyber Verification Program (CVP) on Claude Enterprise. Someone has to assign it to a role, and that person must be an Owner or Primary Owner. The steps are:

1. Open Organization settings > Programs.
2. Select "Give access" beside your tier (Defense Access, Red Team Access, or Specialized Access).
3. Pick an existing role or type a name for a new one.
4. Add the groups that need access.
5. Check the total, then select "Give access."

Afterward, confirm that the tier's status reads "Active." Selecting the tier's name shows you who has access.